**Scope of How Claude participates**

**How Claude participates**, the Claude Tag setting for when Claude replies in Slack, exists separately for each channel. No workspace-wide or organization-wide version of it exists. Making Claude mention-only across many channels therefore means selecting **Only when @-mentioned** in each one. The setting applies to a channel's messages and not to DMs. When only one thread needs quieting, ask Claude in that thread instead of changing the channel's setting.